**Q: We use lots of form fields and approvals in Process Street. What does the Claude integration have for those, and is there anything for looking up people?**

The Process Street integration for Claude lists tools for all three. Its Claude marketplace listing shows four form field tools: `listFormFields`, `listFormFieldOptions`, `listFormFieldValues` and `listFormFieldValuesByTask`. Two of those names refer to form field values, and one of the two, `listFormFieldValuesByTask`, carries the suffix "ByTask". For approvals, the listed tool is `listApprovals`, and for people it is `listUsers`. All six names start with "list", and together they make up six of the 24 tools on the Process Street listing.